**After years of integrations I don't trust field names until I see them twice. Is it true that the Zoom Probe SDK's diagnostic report is described differently in the docs and the sample?**

It is true. The Zoom Probe SDK docs show the fields `basicInfo` and `supportedFeatures`, whereas the README of the `zoom/probesdk-web` sample also references `basicInfoEntries` and `featureEntries`. The partner-built Zoom plugin for Claude, in the anthropics/knowledge-work-plugins repository, labels this report shape drift in its Probe SDK validation notes. Its recommendation is to use an adapter layer for diagnostic report fields, that is, a piece of your own code that sits between the SDK's report and the rest of the app, so the rest of the app does not read those names directly.